Every Monday, an IT administrator at a state transportation agency compares a spreadsheet of staff teams with the member list in Claude for Government and fixes roles by hand. The same teams already exist as groups in the agency's identity provider.

Directory sync, also called SCIM provisioning, fits this case. It brings users and groups from the identity provider into Claude for Government, so the existing groups can drive the setup. The administrator first routes the synced groups to organizations, which are the units inside the agency's tenant that hold users. The groups are then mapped to seat tiers, which decide model access and usage, and to roles, which decide what a member can manage.

The feature is optional. While it is connected, though, the directory is the source of truth, and a role or seat tier set by hand can be overwritten.